A careful reviewer on a publishing company's platform team reads any instructions before letting a coding assistant follow them. She wants to know how the migration guidance in Anthropic's single agent loop kit is organized.

The front door is `skill/SKILL.md`, a short file that points at one step file at a time. The six step files are in `skill/steps/`:

| File | Purpose |
| --- | --- |
| `00-audit.md` | Inventory every subagent and give each a verdict |
| `01-baseline.md` | Reuse evals, fill gaps or build one if none exists, and score today's system |
| `02-merge.md` | Merge two subagents that always run together |
| `03-fold.md` | Fold a subagent into a skill and tools |
| `04-as-tool.md` | Keep a subagent, but call it as a tool with a structured result |
| `05-upkeep.md` | Shrink the prompt, prune skills, settle ownership |

She can read `SKILL.md` first and then the steps in numbered order.